**Two ways to get the right credential**

Adaeze leads a small infrastructure team at a logistics firm. A new colleague asks her where to get the credential needed to manage the identity issuers in their Claude organization.

The federation issuer endpoints in the Claude platform's beta organization API require an OAuth access token with the `org:admin` scope, and that token has two possible origins. The first is a login command that requests the scope:

```
ant auth login --scope org:admin
```

The second is a workload identity federation (WIF) rule. A token from either origin meets the requirement for Create, List, Get, Update and Archive Federation Issuer, provided it has the `org:admin` scope.

Adaeze adds one warning for her colleague: an Admin API key is not a third option, because these endpoints do not accept Admin API keys.